Which ceiling did the run hit? For a Claude Managed Agents (beta) dynamic workflow that ends with `result.type: "error"`, the answer is in `result.error.type`. Outliving the run's lifetime shows as `timeout_error`. Too many threads for the run's thread limit shows as `thread_limit_error`. The server's further limits on a workflow have no value of their own. They share one with a run the server couldn't continue and a session terminated by an unrecoverable error, so that value alone doesn't prove a limit was involved. The shared value is `unknown_error`.